**Before I commit to an offering: how can I tell whether a particular Claude feature works on Google Cloud?**

Find the feature's page through Anthropic's Features overview and read its **Availability** section. Every offering that supports the feature is named there. Google Cloud has two offerings, so look for the exact one you plan to use: Claude Models on Google Cloud (Anthropic managed) or Claude Models on Google Cloud (Google managed). That is the route for checking a single feature. For a view by offering, the Anthropic managed page and the Google managed page each carry their own section on feature support.